**Capping member spending in a Claude Enterprise organization**

An organization may want to put a recurring ceiling on how much usage credit each member spends, trace which level a member's ceiling comes from, and respond when members ask for more. These jobs belong to the Claude Enterprise Admin API, currently a public beta. Two conditions have to be met before it can be used: the organization is on a Claude Enterprise plan, and usage credits are switched on. Turning on usage credits is done by the Primary Owner, in Claude's Billing settings.